**Will a user learn that a government asked Anthropic for their data?**

A person whose data is sought by a government can expect to be told by Anthropic, with limits. No notice goes out if Anthropic believes the law prohibits it, and rare exceptions also exist, including a child at risk of harm or an emergency. This default of informing the user is the notice commitment in Anthropic's policy for handling governmental requests for user information.